**Agent SDK: what decides if a tool just runs or waits for someone's OK?**

Permission configuration does. In the Claude Agent SDK, permissions control which tools run automatically and which require approval.

To pre-approve a custom tool, add it to your allowed tools: `allowed_tools` in Python or `allowedTools` in TypeScript. This Python example pre-approves a `convert_units` tool, where `converter_server` is an in-process MCP server created with `create_sdk_mcp_server`:

```python
options = ClaudeAgentOptions(
    mcp_servers={"converter": converter_server},
    allowed_tools=["mcp__converter__convert_units"],
)
```

For the opposite case, the TypeScript SDK lets you require approval for Claude's calls to a tool, or block them. Add a `permission_policy` for that tool to the config object that `createSdkMcpServer()` returns.